Claude Platform's computer use tool equips Claude with two abilities: capturing screenshots of a desktop environment and operating that desktop's mouse and keyboard. Together they support autonomous desktop interaction, so a request such as "Save a picture of a cat to my desktop" can be carried out through on-screen actions. In its toolset version, `computer_toolset_20260801`, the abilities appear as member tools including `screenshot`, `left_click`, `type` and `zoom`. The developer's application executes each call in an environment the developer controls.